# Releasing a new system prompt or tool list under Claude's preserved thinking

With preserved thinking on the Claude API, a harness (the code that assembles each request) replays the `thinking` blocks from earlier turns. Each block's `signature` records the conversation that came before it, and the *prefix check* confirms that this earlier content is unchanged. A deployment that alters `system` or `tools` therefore edits every conversation already in progress. The release that converts a harness to append-only behavior can itself be such an edit if it reaches those conversations.

**Rollout steps**

1. For each open conversation, store the `system` and `tools` from its last successful request.
2. Keep sending those stored values for as long as the conversation continues. Do not roll back to an older version either: the newest thinking was generated after the last version, so an earlier one invalidates it.
3. Send the new `system` and `tools` only in conversations that start after the release.
4. Leave each running conversation's opening message as it was last sent. Deliberately moving a file out of that message, or out of `system`, is the exception.

**Changes that cannot wait**

Some changes belong in running conversations too. When a tool is withdrawn for safety, append a `tool_removal` block. When an instruction changes for safety, append a system message. Both are additions, so the earlier content stays as it was.

Content that must be deleted is handled differently. If the stored `system` or `tools` holds a secret, injected text or personal data that you must delete, stop sending it, even in running conversations. Remove it there and delete all of those conversations' thinking blocks.